Confining data to one country or one data center may not fit how a processor's systems are built, so a customer's hard residency clause calls for the playbook's data location position and a check on what the company can really commit to. Uncapped processor liability is described as a "bet-the-company" risk, answered with the playbook's position on liability for data. Claude receives both instructions for reviewing a customer's Data Processing Agreement from `dpa-review`, a privacy-legal plugin skill in Anthropic's claude-for-legal repository.